A developer who knows the basics of Claude API capacity, such as the automatic assignment of usage tiers, may want a fuller explanation. Further reading on both usage tiers and rate limits is in the Claude Platform Docs. Someone who instead wants to see the tier and limits that apply to them right now should look in the Claude Console.